Claude Opus 5.5 was measured by Anthropic at four effort levels on a SWE-bench Pro subset. At `low` it solved 87.4% of tasks for $0.11 USD per task. At `medium`, its default, it solved 92.8% for $0.21 USD. At `high` the result was 95.3% for $0.29 USD, and at `xhigh` it was 96.7% for $0.74 USD. The `xhigh` score comes from a single run, and the others pool two runs. Costs are per task, not per solved task.